**`domain_read_only` in the Claude Tag API**

`domain_read_only` is returned when you try to update or delete a read-only domain entry in a Bundle. Domain entries allow or block hosts, and messages call them Bundle Domains. The status is `400`, with this message:

```text
the Bundle Domain is read-only
```

Edit or remove the entry in claude.ai instead. If claude.ai doesn't list it, ask your Anthropic account team. The Claude Tag API is a beta that only Claude Enterprise organizations can use.